**Turning off auto-memory in a project with its own setting**

In a Claude Code project that had its own setting, switching auto-memory off did not work before January 5, 2027. Claude Code 2.1.359 made it work, and also made clear which projects the control applies to. Both improvements concern the same control: the Auto-memory switch, which you reach by running `/memory`.